**The wait tool and the system prompt**

The wait tool is the async tools entry in `tools` that Claude calls when it has nothing else to do or say until a slow call's result arrives. Declaring it has a side effect on the Claude Messages API: the API might add a short paragraph to the system prompt. That paragraph isn't counted toward input tokens, but it does use some of the context window. The application has no part in writing or parsing it.